A head of people operations is running an internal program to get staff in every department using AI, and she wants to know how far another company has taken it. Zapier provides a reference point. Anthropic's January 21, 2026 article "Eight trends defining how software gets built in 2026" reported that Zapier achieved 89% AI adoption across its entire organization, with 800+ agents deployed internally. The adoption figure covers the whole company rather than a single team, which makes it relevant to a program like hers. The agent count refers to AI agents put to work inside Zapier itself. Anthropic gave Zapier, alongside Rakuten and TELUS, as an example of organizations putting these patterns into practice. Both numbers are as Anthropic reported them on that date.